During an audit at a regional lab company, an IT technician found Cowork tasks from months ago on a spare laptop, even though the retention period was 30 days. The laptop had sat powered off in a cabinet.

Under the HIPAA configuration on Claude Enterprise, Claude Desktop checks for inactive Cowork (local mode) tasks to delete after it starts, then every six hours while it stays open. The check runs only when all of these hold: Claude Desktop is open, the member who owns the tasks is signed in, that member is switched to the organization, the computer is online, and Claude Desktop can read `cleanupPeriodDays`, the retention setting.

The laptop kept its data because nobody opened the app. An offline computer keeps its data too, and tasks also stay after their owner signs out or while the owner stays switched to another organization.